**Q: My client needs to find out which protocol versions a server speaks and what it can do. Is there a request for that in MCP?**

Yes. In version 2026-07-28 of the Model Context Protocol (MCP) docs, the request is:

```
server/discover
```

An MCP client uses `server/discover` to query three things about an MCP server: its supported protocol versions, its capabilities and its identity. Capabilities are the features and operations that a client or server supports, such as tools, resources or prompts.

This feature is called discovery, and it is part of the MCP data layer, the JSON-RPC 2.0 based exchange protocol that defines message structure and semantics between clients and servers.